Session history in Claude Managed Agents (beta) is kept until you delete the session. Archiving is not deletion: an archived session keeps its history. A session in the `running` state cannot be deleted. If you want a session's events to outlast the session, copy them to your own logs with the events API first, and delete the session afterward.